Seeing the MCP connector or Agent Skills listed as unavailable on Amazon Bedrock's `bedrock-mantle` endpoint tells a developer about that endpoint only. The managed agent offering that Amazon Bedrock also hosts uses a separate endpoint and keeps its own list of unavailable features. It also needs its own client and setup, and it has its own defaults for permission policies. Its name is Claude Managed Agents.